Adspirer Social Ads, the Claude marketplace agent for Meta Ads and TikTok Ads, provides cross-platform reporting on seven measures: ROAS, CPA, CPM, CPC, CTR, frequency and spend. It pairs this reporting with conversion-funnel analysis that runs from impression to purchase. Its listing groups these features under the label "Deep analytics and funnel diagnostics."